**Choosing hosting and network access for a Managed Agents environment**

Cloud or self-hosted, open or limited networking, and packages are all settings of an environment in the Claude Managed Agents beta. Hosting is chosen with `config.type` (`cloud` or `self_hosted`), network access with `config.networking.type` (`unrestricted` or `limited`, a union type), and packages with the `config.packages` object. Alongside `config`, the body needs a `name` and can carry `description` and `metadata`. The request is CreateEnvironment, called as `client.beta.environments.create` in the Python and TypeScript SDKs.

```json
{
  "name": "build-env",
  "config": { "type": "cloud", "networking": { "type": "unrestricted" }, "packages": { } }
}
```